To widen its pool of fellowship applicants and look more closely at each candidate, Brian Impact Foundation turned to generative AI. Project director Soomin Syd Kim's team built a platform in which Claude condenses massive amounts of data into summaries of potential fellows that are easy to read. The team named it the Benevolence Enhancing Expert System, abbreviated BEES.